Minutes after a fresh Access Transparency event appears, the hourly check at a vinyl-record marketplace lists it as neither passed nor failed. The developer considers adding a custom retry queue to chase it.

No queue is needed with `axt-verify run`, Anthropic's verifier for the transparency log (beta). The event's outcome is Pending, which means that its index lies beyond the latest published checkpoint, the signed statement that commits to the log's entries so far. This is normal for a short time after an event appears.

`run` reports the event without failing on it and records it. A later run verifies it once a checkpoint covers it. The grace period has an end: if coverage takes longer than 24 hours, `axt-verify` fails the event, which produces exit status `1`.